The MCP Server Evaluation Guide, from the mcp-builder skill in Anthropic's anthropics/skills repository, specifies XML as the output format for an evaluation. The root element is `<evaluation>`. Inside it, each `<qa_pair>` element holds one `<question>` and one `<answer>`, and the answer is a single verifiable value. The guide's template shows one pair:

```xml
<evaluation>
   <qa_pair>
      <question>Your question here</question>
      <answer>Single verifiable answer</answer>
   </qa_pair>
</evaluation>
```